A developer is building a helper that answers questions about fast-moving JavaScript frameworks. She wants the model whose built-in knowledge runs latest, and she wants an honest "knows about things up to" note in the interface.

Claude models list two dates. The reliable knowledge cutoff is the date through which the model's knowledge is most extensive and reliable. The training data cutoff is the broader range of data used. Her note should show the first.

For the latest lineup the two dates coincide. Both are Oct 2026 for Claude Opus 5.6 and Claude Sonnet 5.6, and both are Jun 2026 for Claude Fable 5.2 and Claude Haiku 5.5.

Claude Opus 5.6 or Claude Sonnet 5.6 therefore gives her the more recent knowledge, four months beyond the other two. Anthropic's Transparency Hub has details on the cutoffs behind each model.